`thinking={"type": "adaptive", "display": "summarized"}` has to be passed explicitly to see a thinking summary from Claude Opus 5+ or Claude Sonnet 5+. A Claude API request that omits `thinking` does get adaptive thinking on these models, but `display` then stays at its default of omitted and the thinking text is empty.

```python
# Anthropic Python SDK
with client.messages.stream(
    model="claude-opus-5-6",
    max_tokens=64000,
    thinking={"type": "adaptive", "display": "summarized"},
    messages=[{"role": "user", "content": "Weigh these two job offers"}]
) as stream:
    for event in stream:
        if event.type == "content_block_delta" and event.delta.type == "thinking_delta":
            print(event.delta.thinking, end="", flush=True)
```